**My MCP server has a tool that fetches web pages. Do my `web_fetch` settings govern it?**

They don't. In Claude Managed Agents (beta), the web settings available on `web_search` and `web_fetch` do not apply to MCP (Model Context Protocol) tools. There is a second difference from the built-in agent toolset: entries in an `mcp_toolset`'s `configs` array don't take a `type` field. An MCP tool entry accepts only `name`, `enabled` and `permission_policy`, so a valid one looks like this:

```json
{ "name": "get_issue", "enabled": true }
```

To restrict an MCP tool, use those fields, either by disabling the tool or by setting its permission policy.